**Our key works for other calls, but this one operation gives a 403. Is the key broken?**

Probably not. On the Claude API, an invalid, revoked or deleted API key produces a 401 `authentication_error`. A 403 Forbidden, with error type `permission_error`, points to permissions: one cause is that the organization or workspace behind your credential is not allowed to perform the operation you requested.

Open the Console and review your organization's access along with the workspace settings. That is where the fix for this kind of 403 lies. A 403 is not a retryable error, so sending the identical request again in a loop won't help.